Three tool names in the Claude marketplace share the prefix `benchling_`: `benchling_agent`, `benchling_task_status` and `benchling_agent_edit_entry`. Someone who meets any of these identifiers while using Claude is looking at a tool supplied by the Benchling connector, which brings Benchling's scientific AI for research into Claude and lists exactly these three.